# Runbook: an exposed Claude Code messaging token

## Situation

Claude Code gives each session with cross-session messaging an inbox socket, where other sessions on the machine deliver text messages. It exports a token for that socket as the `CLAUDE_CODE_MESSAGING_TOKEN` environment variable. A developer pasted the token's value into a bug report by mistake.

## Revoke the token

Restart the computer that Claude Code runs on. Exiting Claude Code doesn't do the job, because sessions can keep running in the background and the token can still work.

## Review how much messaging you want

Revocation deals with the token. Separately, Claude Code has three controls that restrict cross-session messaging itself:

- `isolatePeerMachines` requires your approval before Claude's `SendMessage` tool reaches a cloud session or a Remote Control session on another machine.
- `crossSessionInbound` set to `refuse` turns away incoming messages.
- Permission deny rules naming `SendMessage` and `ListAgents` remove those tools, which stops Claude from sending messages and listing sessions.

Think before denying `SendMessage` if you rely on subagents or agent teams. Claude messages subagents and teammates with that same tool, so the rule removes that ability along with cross-session sends.

## Apply it across an organization

Administrators can place the last two controls in managed settings:

```json
{
  "permissions": {
    "deny": ["SendMessage", "ListAgents"]
  },
  "crossSessionInbound": "refuse"
}
```

Under this configuration, each session's inbox socket is still bound. Claude Code drops every message that comes in on it and delivers none to Claude. The loss of subagent and teammate messaging applies here as well.